**Which definitions apply for the rest of the turn?**

Midway through a turn, a script by Claude Opus 5.5 may need to call `query_database` a second time, and the model may want tools after the script ends. Both draw on the same set of definitions. Under programmatic tool calling on the Claude API (code execution tool version `code_execution_20260120` or later), that set comes from the request in which your client handed back the tool result. What the model and its code can use until the turn ends is the `tools` array of that continuation request, so it should match the original request's array.